A ticket lands with the administrator who manages a manufacturer's firewall: a development team wants a hosted agent to reach a server inside the company network. He writes back asking which ports to open and what public address the server will need.

If the team uses MCP tunnels, the answer to both questions is none. Anthropic announced MCP tunnels on May 19, 2026 in research preview, with access by request, to connect Claude Managed Agents to Model Context Protocol (MCP) servers inside a private network. The customer deploys a lightweight gateway, and that gateway makes a single outbound connection. The design needs no inbound firewall rules and no public endpoints, and traffic is encrypted end to end. What the administrator has to account for is the gateway and its one outgoing connection.